Three small things broke when a dog-training chat app left the Claude Agent SDK for Claude Managed Agents (beta). Typing `/tricks` reached the agent as literal text, replies lost their usual layout, and nothing capped how long an exchange could run.

All three are part of the tradeoff for Anthropic running the agent loop: a few conveniences that the SDK handled automatically become the client's responsibility.

- **Slash commands and output styles:** apply them in your client, either before sending the `user.message` event or after receiving the `agent.message` event. The app can expand `/tricks` into a full request on the way in and reformat the reply on the way out.
- **Turn limits:** the SDK option `max_turns` (TypeScript: `maxTurns`) is replaced by counting turns client-side. Keep a counter in your own code and apply the app's limit there.